# How to list vault credentials with Terraform and find their authentication details

The `anthropic_beta_vault_credentials` data source in the Anthropic Terraform provider returns the credentials stored in one vault. The provider is beta pre-release software, and breaking changes may require updates to a configuration.

**Step 1: Declare the data source.** Only `vault_id`, the identifier of the vault to list credentials for, is required. The optional `include_archived` defaults to `false`, and leaving `max_items` unset or at 0 fetches every item.

```hcl
variable "vault_id" {
  type = string
}

data "anthropic_beta_vault_credentials" "all" {
  vault_id         = var.vault_id
  include_archived = true
}
```

**Step 2: Look inside `items`.** Each entry in this read-only list has an `id` of the form `vcrd_...`, a `display_name` and an `auth` object. Under `auth` are three nested schemas: `environment_variable`, `mcp_oauth` and `static_bearer`.

**Step 3: Read the server address under `static_bearer`.** The path `items.auth.static_bearer` offers exactly one attribute, `mcp_server_url`. This read-only String, which the schema flags as Sensitive, tells you the URL of the MCP server the credential authenticates against.

**Step 4: Know where the OAuth branch ends.** When an `mcp_oauth` credential supports token refresh, its `refresh` object includes `client_id`, the OAuth client ID used when refreshing the access token, and `token_endpoint`, the Sensitive URL used for that refresh. Alongside them sits `token_endpoint_auth`, whose nested schemas are named `none`, `client_secret_post` and `client_secret_basic`. No child attributes are documented for any of those three, so the schema documentation gives you no fields to reference below `items.auth.mcp_oauth.refresh.token_endpoint_auth.client_secret_basic` or its two siblings.